Changing the model, prompt or tools of the agent in the Slack × Claude Managed Agents quickstart begins with an edit to its file, `agents/slack-assistant.md`. The outcome is a new version of the same agent, published while every file that the `claude-lock.json` lockfile tracks is reconciled. One `ant` CLI command does this, given without the `agents environments` arguments used at creation:

```bash
ant apply
```